Priya maintains a small open-source library and wants an AI coding tool to run as a step in her repository's automation, the same way her linter and test suite already do. She is looking for something she can build her own workflow around.

The base action, kept in the `base-action` directory of the anthropics/claude-code-action repository, is a GitHub Action that allows running Claude Code within GitHub workflows. Its README says it can be used to build any custom workflow on top of Claude Code. It is a thin wrapper that installs and runs Claude Code with the inputs provided, and it enforces no trust boundaries itself, so Priya is responsible for ensuring that the working directory and prompt are trusted. For workflows that process untrusted input, such as issues or fork pull requests, the README directs users to `anthropics/claude-code-action` instead.